**Q: If I fix a bug myself and push, the PR review crew notices without spending another model call to check, doesn't it?**

Yes, for proven findings. On a later push, the claude-quickstarts pull request review crew reruns each earlier proof test (the failing test that demonstrated a bug) on the new head with no model call. If the test now passes, the comment says the bug was fixed since, and if it still fails, the finding stays. When a test no longer runs on the new head, the finding reads "its test no longer runs here; a person decides"; it leaves the exit code and still counts for people. A finding that was never proven stays in the folded list, and no test is run again for it.